**Q: Outside counsel still holds our purchase agreement. That means I can't set up the claude-for-legal integration tracker until they send it over, correct?**

Not correct. The integration-management skill in the corporate-legal plugin of Anthropic's claude-for-legal repository can run `--init` without the purchase agreement. It accepts any combination of a deal summary or term sheet, an integration to-do list or post-close checklist from outside counsel, an existing workplan or tracker, a closing checklist, or a Required Consents list alone. With nothing written down, you can describe the deal in plain terms: who was acquired, when it closed and what remains open.

The tracker is designed to be built out progressively. Partial inputs give a starter tracker that the attorney fills in, while the full agreement still produces the most complete result.